**What look does Claude Opus 4.8 fall back on when I ask for a UI or a deck and give no visual direction?**

Expect a consistent house style with four traits:

- a warm cream or off-white background, around `#F4F1EA`
- serif display type such as Georgia, Fraunces, or Playfair
- italic accents on individual words
- a terracotta or amber accent color

Claude Opus 4.8 applies this default to slide decks and to web UIs alike, so a pitch deck and a landing page can come out looking related. The style reads well for editorial, hospitality, and portfolio briefs. It is a poor fit for dashboards, dev tools, fintech, healthcare, or enterprise apps.